A project that counted on git's `post-checkout` hook to set up a fresh worktree lost that step in Claude Desktop Code sessions on 2026-11-03, when v4.16336.0 stopped running the hook at worktree creation. This matched Claude Code, whose own worktrees run none. Commits there were unaffected: `pre-commit` and other hooks continue to run for them. To get ignored files like `.env` copied into each new worktree, list them in `.worktreeinclude`.